**Q: We've deleted an EFS customer's user profile, and they're asking whether they can tear down their bucket and revoke Anthropic's access. Can I just tell them to go ahead?**

Not yet. When your platform deletes the user profile of an Enterprise Frontier Safeguards (EFS) customer on Claude Platform, have the customer keep three things: their bucket, any key, and Anthropic's access to both the bucket and the key.

If the customer wants to remove that access, talk to your Anthropic account team before they do it. Ask the customer to leave everything in place until you've had that conversation.